**Default request timeout (Anthropic Python SDK, non-streaming)**

The default timeout of the Anthropic Python SDK is 10 minutes for non-streaming requests to the Claude API. A request that times out counts as a retryable failure, so with default settings it is retried twice. The exception that the SDK raises on timeout is `APITimeoutError`. Developers who need a different limit can set it with the `timeout` option.